`in-review` is the status that moves a Model Context Protocol (MCP) Specification Enhancement Proposal (SEP) to formal review. The sponsor sets it after verifying that the sponsorship decision and prior discussion are linked in the pull request description. The working group (WG) Lead or the sponsoring Core Maintainer submits the SEP to the review queue at voting.modelcontextprotocol.io/p/seps. Release managers schedule reviews during the release cycle's review window, and the author and sponsor may present the proposal.